`slws_` begins the ID of a Slack workspace in the Claude Tag API, a beta for Claude Enterprise organizations only, and List Slack Workspaces provides it. Sending that ID as `slack_workspace_id` attaches a Bundle, a named set of access for Claude, to the workspace. The Bundle then also reaches the workspace's channels, including public ones. The Python call looks like this:

```python
client = anthropic.Anthropic()

target = client.beta.organization.claude_tag.bundles.targets.create(
    "capp_011CZkZjLP1cWxj5EtMmdgbq",
    target={
        "type": "slack_workspace",
        "slack_workspace_id": "slws_011CZkZnWa7xPc3uJfZe5LgT",
    },
)

print(target.id)
```